**Can't I just tell Claude Cowork "score my pipeline" and let it work out what matters?**

Name the criteria instead. When your prompt lists what to score on, such as stage hygiene, whether there's a real next step, and age in stage, Claude Cowork gets the rubric your manager uses. The score then means something in the pipeline meeting, where otherwise it would be a generic health number. One way to word it:

```
Score each open opp in this week's pipeline on stage hygiene, whether there's a real next step, and how long it's sat in stage.
```

Placing your stage exit criteria in the working folder helps too, because Cowork then scores hygiene against your definitions.